**Q: mabl MCP server: which tools for analyzing results or comparing versions?**

Six of the tools listed for the mabl MCP server, the mabl plugin in the Claude marketplace, deal with analysis and comparison:

```
analyze_mabl_failure
analyze_mabl_results
analyze_test_impact
check_release_readiness
compare_mabl_flow_versions
compare_mabl_test_versions
```

Three begin with `analyze_` and are named for failures, results and test impact. `check_release_readiness` is named for release readiness. The two `compare_` tools are named for versions of flows and versions of tests. Note that `analyze_test_impact` and `check_release_readiness` have no "mabl" in their names, unlike the other four. The marketplace listing names failure analysis among the things the mabl MCP server enables.